The Menti plugin for Claude, which makes Mentimeter presentations, provides eight tools. Its listing in the Claude marketplace names them as follows:

- `create_presentation`
- `get_presentation`
- `get_presentation_results`
- `list_presentations`
- `list_themes`
- `modify_presentation`
- `modify_presentation_settings`
- `show_presentation_preview`

Seven of the eight names refer to presentations, while `list_themes` is the only one that refers to themes.